For a real estate listings site, a developer sets up one secret covering three services: maps, photos and mortgage rates. The request fails because of a single host:

```text
allowed_hosts: covers a host that a read-only credential of the bundle also covers
```

That message belongs to `credential_host_in_use`, which the Claude Tag API returns with status `409`. The API is in beta and available only to Claude Enterprise organizations. The Bundle already contains a read-only credential, meaning one that is changed in claude.ai and not through the API, and it covers a host that the request's `allowed_hosts` covers too. `error.details.credential_id` identifies it.

Two fixes exist. The developer can take the overlapping host out of the request, or open claude.ai and remove the host from the read-only credential.